`claude-opus-4-20250514` and `claude-sonnet-4-20250514` shared one timeline on Anthropic-operated platforms: both were deprecated on April 14, 2026 and retired on June 15, 2026. `claude-opus-4-1-20250805` was deprecated on June 5, 2026 and retired on August 5, 2026. `claude-sonnet-4-5-20250929` was deprecated on September 30, 2026 and retired on November 30, 2026. Retired models are no longer available, so requests to these four fail on the Claude API. Partner-operated platforms such as Amazon Bedrock keep separate schedules.